**Worked example: shopping for a gift with Glovo in Claude**

This example follows one imagined shopper through the flow that Glovo's listing in the Claude marketplace describes for Glovo in Claude. The shopper wants flowers for a friend.

*The request.* She writes what she wants in everyday phrasing, such as "I need flowers for a friend's birthday." According to the listing, users simply ask in their own words. Flowers and gifts are both among its example categories, along with pet supplies, electronics, clothes, skincare and supermarkets.

*The refinement.* Suppose the first results are too broad. The listing names five ways to narrow them: budget, brand, features, ratings and preferred stores. The shopper might add a spending limit, ask for well-rated options, and mention a store that she likes. For a different purchase, such as electronics, brand and features would be the natural criteria to add.

*The check.* Before choosing, she looks at the information that the listing says users can view: live availability, prices and store details. With these she can see whether an item is available, what it costs and which store offers it.

*The order.* Once she has decided, the process moves to Glovo. The listing states: "When you're ready to order, Claude takes you directly to the Glovo app or website to complete your purchase." The asking, refining and viewing happen in Claude, and the shopper finishes buying the flowers in Glovo's app or on its website.